JQL clauses are the field names that a query in JQL, Jira's issue search syntax, can filter on. The JQL reference of the jira-api skill in `anthropics/claude-tag-plugins` lists the ones below. Two carry notes: `epic` can also be written `"Epic Link"`, and `text` performs full-text search.

```
project, issuetype, status, statusCategory, priority, resolution, assignee,
reporter, creator, labels, component, fixVersion, affectedVersion, sprint,
epic (or "Epic Link"), parent, summary, description, comment, text,
created, updated, resolved, due, lastViewed, key, id, watchers, votes
```